Sending `files-api-2025-04-14`, the beta header from before the Claude Files API left beta, changes what comes back about expiry: such requests receive a file's expiry field only when an expiry is set. In the Anthropic Java SDK, the recommended route is `client.files()` with no beta header, available from SDK 2.56.0. There, `FileMetadata.expiresAt()` returns an `Optional` that is empty for a file without an expiry.